Project memory in Claude Code Projects makes a project a good fit for an area you keep feeding, such as the bugs, stack traces, and review requests for one service. You paste these into the conversation as they reach you, and a pitfall you tell Claude to remember after one fix is in project memory for the next. Projects is a public beta on Pro, Max, Ultra, Team, and Enterprise plans.